A developer on a garden irrigation app keeps two descriptions of the same tool input: a Go struct that the code uses and a hand-written JSON schema that tells Claude what to send. After a field was renamed in one place and forgotten in the other, the two drifted apart.

With the beta tool runner in the Anthropic Go SDK, the struct is the only definition needed. The input schema for a runner tool is generated automatically from `jsonschema` tags on the struct:

```go
type GetWeatherInput struct {
    City string `json:"city" jsonschema:"required,description=The city name"`
}
```

The `json` tag names the field `city`. The `jsonschema` tag marks it as required and gives it the description "The city name". When `GetWeatherInput` is the input type of the handler passed to `toolrunner.NewBetaToolFromJSONSchema`, the schema comes from these tags, and the separate file can be deleted.